**Q: I've wired up plenty of MCP connectors. I assume Cortellis CMC Intelligence gives Claude separate tools for small molecules and biologics?**

It doesn't. The Cortellis CMC Intelligence MCP connector for Claude provides a single tool, and its name is `Cortellis_CMC_Intelligence_Agent`. That is the only entry under Tools in the connector's Claude marketplace listing, so there is no split by drug product type. The connector's content does include both small molecule and biologic drug products, with pre- and post-approval requirements, drawn from Clarivate's human-curated global regulatory CMC content. The tool count is still one: `Cortellis_CMC_Intelligence_Agent`.